**`data`, `has_more` and `next_page` in List projects**

The response of the Compliance API's `GET /v1/compliance/apps/projects` has three top-level fields. `data` is the array of projects, `has_more` is a boolean that says whether more records exist, and `next_page` is a token string or null. Send the `next_page` value as the `page` query parameter to fetch the following page. Treat the token as opaque: do not parse or interpret it, because its format may change without notice.